An application built on Managed Agents cannot ask Claude Platform to compare consecutive requests and name the change behind a prompt cache miss. An application that calls the Messages API can, whichever model it uses, and it can do so on either the Claude API or Claude Models on Google Cloud (Anthropic managed). The capability that divides these two cases is cache diagnostics, which a Messages API request opts in to by including the `diagnostics` object.